**Q: Which tools does the HCPCS connector for the procedure-coding skill expose?**

There are four. The `hcpcs_codes` MCP connector, used by the procedure-coding skill in Anthropic's Claude for Healthcare plugin, provides these tools:

- `search_codes`
- `lookup_code`
- `validate_code`
- `list_codes`

The skill requires this connector for HCPCS Level II coding, and its README says it will not propose Level II codes from memory. These four names should not be confused with the tools of the optional `cpt_codes` connector, which are `cpt_search_codes` and `cpt_lookup_code` and serve CPT coding.